**Q: I thought `project_read` always hands back the document text, but `content` is undefined for one of my bigger docs. Did the read fail?**

An undefined `content` doesn't by itself mean failure. In the TypeScript Agent SDK, the `Projects` tool's `project_read` method delivers a doc in one of two ways. Small text docs arrive inline in the `content` string. Larger docs are written to disk instead, and the output gives you their location in `local_file`. Both fields are optional in `ProjectsOutput`, so handle each case:

```typescript
if (output.method === "project_read") {
  if (output.content !== undefined) {
    console.log(output.content);
  } else if (output.local_file) {
    console.log(`Saved at ${output.local_file}`);
  }
}
```

Here `output` is a `ProjectsOutput` value. For your bigger doc, look for `local_file` and read the file at that path.